# Code review: a Rust schema type for Claude structured outputs

The pull request adds lead extraction through the Claude API's Rust SDK. It uses JSON outputs, the structured outputs feature in which a schema sent as `output_config.format` shapes Claude's reply. The submitted type and call are:

```rust
#[derive(Debug, Deserialize)]
struct Lead {
    name: String,
    email: String,
    details: std::collections::HashMap<String, String>,
}

let response = client.messages().parse::<Lead>(params).await?;
```

**Missing derive.** A type named in `parse()` needs both `Deserialize` from serde and `JsonSchema` from `schemars`. With both in place, the SDK transforms the type's schema, sends it, and hands back the value through `response.parsed_output?`.

**Dependencies.** Please install with the features enabled, meaning `schemars` on the `anthropic` crate and `derive` on `serde`:

```bash
cargo add anthropic schemars serde --features anthropic/schemars,serde/derive
```

**The `details` map.** A map names no keys, so Claude has none listed to fill in. Every key of every object should appear in the schema. The feature only reads the plan and the demo request, so both can become fields:

```rust
use schemars::JsonSchema;
use serde::Deserialize;

#[derive(Debug, Deserialize, JsonSchema)]
struct Lead {
    name: String,
    email: String,
    plan_interest: String,
    demo_requested: bool,
}
```

**Length of `name`.** The description proposes capping this field through the schema. The API does not enforce string lengths, and it also leaves some nonstandard keywords unenforced. Add the check in Rust after reading `parsed_output`. The same gap exists for inputs under strict tool use (`strict: true` on tools), should this service adopt it later.

**Future growth.** Structured outputs accept standard JSON Schema within the API's JSON Schema limitations and complexity limits. A struct that derives cleanly still has to produce a schema inside those bounds.